**I'm making a quiz generator for my board game's rulebook, and I don't want Claude mixing in rules from other games it knows. Is there a name for the fix?**

The technique is called external knowledge restriction, and it suits any task where the answer should come strictly from material you supply. You explicitly instruct Claude to use only information from the provided documents and not its general knowledge:

```text
<documents>
{{DOCUMENTS}}
</documents>

Write ten quiz questions using only information from these documents. Do not use your general knowledge.
```

Here `{{DOCUMENTS}}` stands for your rulebook text. Both halves of the instruction are stated: what Claude should draw on, and what it should leave aside. This is one of the advanced techniques for reducing hallucinations, meaning output that is incorrect or inconsistent with the context. It doesn't remove them entirely, so compare the questions with your rulebook.